Print statements were enough while a houseplant-care app was a prototype. Now it has paying users, its diagnosis feature calls the Messages API, and the two co-owners disagree on what to buy. One wants to watch the whole backend in production; the other wants one tool for building the product.

Claude's OpenTelemetry traces can go to a partner for either preference. Pydantic Logfire offers production-grade AI and general observability. PostHog is an all-in-one platform for building successful products. Both are Anthropic partners, and traces travel over the OpenTelemetry Protocol (OTLP).

To begin without special permission, they install the Anthropic SDK and register a tracer provider. Spans default to Metadata only (`metadata_only`): identifiers, timing, status and token counts, among other metadata. Switching to `content` adds prompts and responses, which the platform stores under its own access and retention settings.